Saving a session file from Claude Managed Agents (beta) to disk follows a sequence in Go: read the whole response body, close the body, check whether the read failed, and write the data out. Below, `f` is a listed file with `Downloadable` true (a false value would cause a 400) and `outDir` is a local directory. The body comes from `client.Files.Download` in the Anthropic Go SDK.

```go
resp, err := client.Files.Download(ctx, f.ID, anthropic.FileDownloadParams{})
if err != nil {
    panic(err)
}
data, err := io.ReadAll(resp.Body)
resp.Body.Close()
if err != nil {
    panic(err)
}
if err := os.WriteFile(filepath.Join(outDir, f.ID), data, 0o644); err != nil {
    panic(err)
}
```